Getting the Claude Buddy app bundle onto a freshly plugged-in M5Stack Cardputer-Adv, the device used as the Code-with-Claude Makers Cardputer, is one of three jobs that a single command performs. The other two are cloning the build-with-claude repo and flashing UIFlow firmware. All three are triggered by this command:

```
/maker-setup
```

It belongs to the CWC Makers plugin, which is listed in the Claude marketplace.